`workspace_id` is the only path parameter of the Claude API's List Workspace Members endpoint. It is a string holding the ID of the Workspace whose members should be returned, and it sits in the URL between `workspaces` and `members`:

```
GET /v1/organizations/workspaces/{workspace_id}/members
```

An example of such an ID is `wrkspc_01AbCdEfGhJkLmNpQrStUvWx`. Pagination settings do not go in the path; they are passed separately as query parameters.